**Is there a separate switch for Transcripts and another for Safety Cases?**

I'm new to Enterprise Frontier Safeguards on Claude Platform. We connected our own bucket, and I'd like to receive just the Transcripts for now and add Safety Cases later.

**Answer:** They come as a pair. With customer-owned storage in Enterprise Frontier Safeguards (EFS, in beta), a workspace's Transcripts and Safety Cases go to the same bucket, and you can't choose one without the other. Getting them takes two steps in order. First, check that the bucket is able to receive them. Second, select that bucket for the workspace under **Safety Case and Transcript storage**. Claude Platform on AWS and Claude Models on Google Cloud (Anthropic managed) each have their own EFS setup steps for that setting.